`x-should-retry` takes one of two values on a Compliance API 503 whose `error.details.error_code` is `deletion_not_run`, the code for a project or file delete in the new projects experience that could not run. With `true`, send the delete again using exponential backoff, and plan for the condition to last a while instead of clearing on the first retry. With `false`, stop retrying, since each further attempt gets back the identical response. If the content still has to be deleted, take the `request-id` response header to your Anthropic representative.